**Q: Column checks in the 3-statement-model skill: what are they?**

A: There are four, and they come before any data is entered. The 3-statement-model skill in Anthropic's anthropics/financial-services repository, which guides Claude in filling out Income Statement, Balance Sheet and Cash Flow Statement templates, has Claude confirm that line item labels sit in the leftmost column. Next, Claude verifies that historical years precede projection years. It then notes the visual border that separates historical periods from projected periods. Finally, it checks that the column order is consistent across all tabs of the template. These checks belong to the skill's review of the existing layout, which is meant to keep data in the right locations and formulas intact.